An infrastructure engineer had a model-based check on Claude Code's tool calls that ended the turn whenever it objected. After he switched it to the kind that inspects files, Claude started carrying on after a rejection, and he went looking for the setting that controls this.

There is no such setting on an agent hook (`type: "agent"`, experimental). With a prompt hook on `PreToolUse` or `PostToolUse`, `"ok": false` ends the turn by default, and `continueOnBlock: true` instead passes the `reason` back to Claude so the turn continues.

When an agent hook returns `ok: false`, Claude Code handles it the way it handles a prompt hook with `continueOnBlock: true` on the same event. On `PreToolUse` and `PostToolUse` the turn therefore continues. Agent hooks have no `continueOnBlock` field of their own, so what he saw is the expected behavior.